Entries in Claude Code's `modelOverrides` setting replace the built-in model IDs that back each row of the `/model` picker. On Amazon Bedrock they also outrank any inference profiles that Claude Code discovers automatically at startup, so a configured ARN wins over a discovered profile. Values that are already native to the provider, including Amazon Bedrock inference profile ARNs and Microsoft Foundry deployment names, are handed to the provider as-is.